A chess coaching app reviews whole tournaments with a player, and its developer has asked the Claude API to drop Claude's reasoning from earlier turns. To decide whether to retain more of it, she wants to know how much each request really removed.

The response states it. Thinking block clearing (`clear_thinking_20251015`) is a strategy of context editing, in beta under the header `context-management-2025-06-27`, and applied strategies are reported in the response's `context_management.applied_edits` list. An entry for this one has the following form:

```json
{
  "type": "clear_thinking_20251015",
  "cleared_thinking_turns": 3,
  "cleared_input_tokens": 15000
}
```

`type` names the strategy, `cleared_thinking_turns` gives the number of thinking turns removed, and `cleared_input_tokens` gives the input tokens removed. In this example three turns accounted for 15,000 tokens. With streaming, the same list arrives in the final `message_delta` event.